Four tools named for contacts (`create-contact`, `update-contact`, `list-contacts`, `get-contact`), two named for messages (`send-message`, `fetch-messages`), and three others (`fetch-call-transcripts`, `list-users`, `list-inboxes`) add up to a set of nine. Together they form the tool list of the Quo plugin in the Claude marketplace, which links Claude to Quo, a business phone system.